**Adding Descope login to an application with Claude**

Implementing signup, login, OAuth, single sign-on (SSO), multi-factor authentication (MFA) or passwordless auth with Descope is covered by one skill for Claude. The passwordless methods it names are OTP (one-time password), Magic Link and Passkeys. Guidance from this skill is targeted, since it detects which framework the application uses. In the Claude marketplace's Descope plugin, the skill is listed as `descope-auth`.